An HR director who dislikes editing files wants to change when matters get sent up to a lawyer. Her company uses the employment-legal plugin from Anthropic's claude-for-legal repository, and she assumes the change means opening a configuration file. It does not have to. The plugin's cold-start-interview skill, which handles setup, ends with a note telling users they can update their practice profile, the saved configuration of their positions, by asking in ordinary language.

The note gives two sample phrasings: "update my playbook to prefer X" and "change my escalation threshold to Y". X and Y stand for whatever the user wants instead. According to the note, the relevant skill will then write the change. The director can use the second phrasing with her new threshold in place of Y. Editing the config file and running `/employment-legal:cold-start-interview --redo <section>` remain available too.